**We run a product on the Claude API with lots of customers. How do I mark a request as belonging to a particular one?**

Put that customer's user profile ID in the `anthropic-user-profile-id` header. A user profile, covered in the beta part of the Claude API reference, records an entity that your platform serves, such as an end-user or a company you resell Claude access to. Sending the profile's `id` in this header attributes the request to that entity. Three kinds of request can carry it: Messages, Message Batches and token counting.

In curl, the added header looks like this:

```bash
-H "anthropic-user-profile-id: uprof_011CZkZCu8hGbp5mYRQgUmz9"
```

The value is the profile's `id` field, which starts with `uprof_`.